`<thinking>` is one of the internal XML tags that Claude Opus 5 can place in its visible text when a Claude API request turns thinking off with `{"type": "disabled"}`. Other internal tags can surface in the same way. The recommended response is to change the configuration: enable adaptive thinking, either with `"thinking": {"type": "adaptive"}` or by leaving the field out, and choose a lower effort level in `output_config.effort`. Where thinking has to remain off, delete any instruction telling the model not to think.